**A step-by-step instruction for numeric answers**

The step-by-step instruction is a system prompt sentence that makes Claude Opus 5.6 work through its arithmetic before it states a result. It addresses requests for only a number at `low` or `medium` effort, where the model occasionally skips steps and miscalculates. Add it if the application depends on such answers.

```text
Before you give a number, work the calculation out step by step, in your thinking or with a tool, even when the user asks for the number only.
```

Errors fell significantly with this sentence in Anthropic's testing, and output tokens rose by a very small amount.